# Worked example: auditing Claude Code configuration changes

Priya wants a log of the configuration files that change during Claude Code sessions. She registers a command hook on the `ConfigChange` event and leaves out the matcher, which would otherwise restrict the hook to one configuration source:

```json
{"hooks": {"ConfigChange": [{"hooks": [{"type": "command", "command": "${CLAUDE_PROJECT_DIR}/.claude/hooks/audit-config-change.sh", "args": []}]}]}}
```

Command hooks get their JSON input on stdin. For this event the input adds `source`, the configuration type that changed, and an optional `file_path`, the modified file. Her script records both with jq:

```bash
#!/bin/bash
jq -c '{source, file_path}' >> ~/claude-config-changes.log
```

With a session open, she edits files in a text editor and checks which source each one belongs to:

| File edited | Source |
| :- | :- |
| `~/.claude/settings.json` | `user_settings` |
| `.claude/settings.json` | `project_settings` |
| `.claude/settings.local.json` | `local_settings` |
| A Markdown file in the user or project `.claude/skills/`, `.claude/commands/`, or `.claude/agents/` folder | `skills` |
| `managed-settings.json` or a file in `managed-settings.d/` | `policy_settings` |

The last row is loggable but not stoppable. Hooks fire when a managed settings file on the machine changes, and Claude Code ignores any blocking decision so that enterprise-managed settings always take effect.

Priya also notes what her log can't contain. Server-managed settings arrive and refresh without running the hook, as do updates to macOS managed preferences and Windows registry policy. On WSL with `wslInheritsWindowsSettings`, a changed Windows-side managed settings file is picked up on the policy poll with no hook run. Rules that she saves with `/permissions` skip the hook in the session where she saves them.